Your customers' names aren't sent to Anthropic when you check them against its list for zero data retention (ZDR) eligibility on Claude Platform, because the comparison runs on your systems. Either tooling of your own or a matching script supplied by your account team can do the work. The code has to read past a header row, split a company's domains on semicolons, and handle companies with none. The values it compares sit in `legal_name` and `domains`, the two columns of the ZDR eligibility list CSV.